Changing only the `Model` string in a C# request can also change the effort level in force. A call that never specifies effort runs at `high` on Claude Opus 5, while the identical call runs at `medium` on Claude Opus 5.5, Claude Opus 5.6 or Claude Sonnet 5.6. Effort is the control for thinking depth on those three always-thinking models. To compare them with Opus 5 at a matching level through the Anthropic C# SDK, assign the same value to `OutputConfig.Effort` in each request.